Suppose a contract-review agent in Claude Managed Agents (beta) starts workflow runs, and the developer has already built a clause-reading agent with a carefully written system prompt and its own tool set. Those settings should stay in force when the run uses that agent. This is how delegation from a coordinator to an agent on its roster works, and dynamic workflows offer the same treatment: any agent entered in `workflows.predefined_agents` runs with its own configuration on the run's threads.